**Q: SEP-932 lists a reference implementation. Where's the code for it?**

What it listed was documentation rather than code. SEP-932 is the Process-type Specification Enhancement Proposal (SEP), created on 2025-07-08, that established governance for the Model Context Protocol (MCP) project. Its reference implementation pointed to pull request #931 and consisted of two documentation files for the community. One held the full MCP governance documentation, and the other held the guidelines for the SEP process, which manages protocol changes. The proposal marked both backwards compatibility and security implications as not applicable. SEP-932 has Final status and is preserved as a historical record, so changes made after finalization are not reflected in it.